# Worked Example: Tagging Inputs in a Meal Plan Prompt for Claude

An application asks Claude to generate meal plans for athletes. Each request supplies four values in a Python dictionary named `prompt_inputs`: height, weight, goal and dietary restrictions. The application interpolates those values, which means it inserts them into a prompt template before the prompt goes to Claude.

Four short values are not much content. XML tags, the paired markers that open and close a labeled block of text, can still improve a prompt's clarity when the interpolated material isn't massive.

**Step 1: Pick a descriptive tag name.** Tag names can be custom. The name should describe what the block contains, since the name itself gives Claude context about the kind of data inside. Sales data might go in `<sales_records>`. For these inputs, `<athlete_information>` fits.

**Step 2: Group the values inside the tag.**

```python
prompt = f"""
Generate a meal plan for the athlete described below.

<athlete_information>
- Height: {prompt_inputs["height"]}
- Weight: {prompt_inputs["weight"]}
- Goal: {prompt_inputs["goal"]}
- Dietary restrictions: {prompt_inputs["restrictions"]}
</athlete_information>
"""
```

**Step 3: Keep the instruction outside the block.** The sentence that asks for a meal plan sits above the opening tag, and the four interpolated lines sit between `<athlete_information>` and `</athlete_information>`. This arrangement makes it explicit that the values are external input about the athlete rather than part of the instructions.

**Result for the developer.** A prompt structured with XML tags is more maintainable and easier to debug. In this template, everything that comes from `prompt_inputs` is gathered in one labeled block, apart from the wording that the developer wrote as instructions.